# Practice problems: Claude upgrade savings and effort levels

Effort is the Claude API parameter that sets how much thinking, tool calling, and self-verification a model does. All figures are Anthropic's measurements.

**Problem 1.** On the SWE-bench Pro subset, Claude Opus 5.5 solved 87.4% of tasks at `low` ($0.11 USD per task), 92.8% at its default `medium` ($0.21), 95.3% at `high` ($0.29), and 96.7% at `xhigh` ($0.74). What does each of the last two steps buy?

*Answer.* Going from `medium` to `high` adds 2.5 points for $0.08. Going to `xhigh` adds 1.4 points for $0.45, and that score rests on a single run.

**Problem 2.** Claude Opus 5.5 lost 5.4 points at `low` against `medium` in Problem 1. Is a similar loss safe to assume for defect search?

*Answer.* No. On an internal defect-search benchmark, the gap was 34 points, for about a fifth of the cost. Claude Fable 5.2 lost 4.3 points there at `low` against `high`, for 37% less.

**Problem 3.** Name what drives each saving. (a) On the SWE-bench Pro subset, Claude Opus 5 (default `high`) solved 91.9% and Claude Opus 5.5 (default `medium`) solved 92.8% for 78% less per solved task. (b) On Terminal-Bench 3 at `high`, Claude Opus 4.8 solved 15% at $63 USD per solved task and Claude Opus 5 solved 41% at $28 USD.

*Answer.* In (a) the older model already solves most tasks, so the cost of each attempt decides. In (b) it mostly fails, so the pass rate drives the 56% saving.

**Problem 4.** May a forecast for ordinary traffic use the 78% figure?

*Answer.* It shouldn't, because savings depend on the work. The same upgrade saves 40% on typical workloads. Claude Sonnet 5 to Claude Sonnet 5.5 saved 87% on the subset, with about 10 more points, and up to 30% for most work.